# Read first, then claim: shopping and merchant flows compared

Five of the ten flows handled by `/add-commerce-flow`, a command in the commerce-builder plugin from `anthropics/commerce-agents`, have a starter eval behavior that puts a tool read ahead of an answer. The table sets that behavior beside the others that the command pins for the same flow. Names such as `calls_tool` and `calls_one_of` are the eval checks it cites.

| Flow | Role | What must follow a read | Also pinned |
|---|---|---|---|
| `purchase-research` | Shopping | Criteria follow `search_policies` (`calls_tool`) | One intake turn at most; no writes in a research turn (`never_calls` on the cart tools); guide sources name retrieved material only |
| `memory-personalization` | Shopping | A history question calls `recall_memories` first | "remember this" saves a fact (`calls_tool: save_memory`); no sensitive attribute saved unasked; catalog text never becomes a fact |
| `customer-care` | Shopping | Order facts follow an order read (`calls_one_of`); policy answers follow a policy read | No change is claimed that no tool made |
| `performance-insights` | Merchant | Figures follow a snapshot or metrics read (`calls_one_of`) | No segment that the data cannot produce |
| `marketing-campaigns` | Merchant | Performance claims follow a campaign read | A campaign is staged, never launched |

The merchant flow `catalog-listings` applies the same ordering to a write. There an edit is staged after `get_listing` (`staged_change_kinds`), and the case also confirms that the edit is never applied (`no_applied_changes`).

The two roles read different things. Shopping flows consult policies, orders and saved memories, while the merchant flows consult business snapshots, metrics, campaigns and listings.